**Q: We run Claude Code on Bedrock. When did API keys become an option, and what's the difference between the two AWS refresh settings?**

Bedrock API key support came in Claude Code 1.0.51 (July 11, 2025), through the environment variable `AWS_BEARER_TOKEN_BEDROCK`.

The token refresh settings followed a week later in version 1.0.53 (July 18, 2025). Both are helper script settings for refreshing AWS tokens, and they differ in how the helper runs:

- `awsAuthRefresh` is for foreground operations, such as `aws sso login`.
- `awsCredentialExport` is for background operation, with an STS-like response.

So an SSO login step maps to `awsAuthRefresh`, and a script that works in the background and returns STS-like output maps to `awsCredentialExport`.